**Why a Rust call returns `BetaFileMetadata` or `FileMetadata`**

The same file upload in the Anthropic Rust SDK yields `FileMetadata` or `BetaFileMetadata` depending on the client that made it, and a skill call likewise yields `Skill` or `BetaSkill`. Endpoints, parameter types and method names stay the same, and a file download gives a `ByteStream` either way. Unprefixed types come from `client.files()` and `client.skills()`; `Beta`-prefixed types come from `client.beta().files()` and `client.beta().skills()`.

```rust
// file is a FileUploadParams; both send POST /v1/files
client.files().upload(file).await        // FileMetadata
client.beta().files().upload(file).await // BetaFileMetadata
```